Sixty engineering firms are waiting for a Claude-based mechanical design assistant. Its developer planned a single launch switch that gives every firm the same enterprise safeguards, and then learned that only some of the firms qualify.

The assistant is classified as a promptable offering, and that classification limits who can receive Enterprise Frontier Safeguards (EFS). Only eligible end customers (your own customers, here the firms) can be served with EFS, and they have to be eligible when you first serve them. Confirm each firm's eligibility before serving it with EFS, not afterward.

The firms that don't qualify can still use the assistant. A promptable offering's other end customers can be served with standard data retention and human review, as [Covered models](https://support.claude.com/en/articles/15425695-covered-models) describes. The launch needs two paths: EFS for eligible firms and standard handling for the rest.